**Q: Can staff on Claude Team log in with SSO and get accounts automatically, or is that Enterprise only?**

Team has it too. Claude Team and Claude Enterprise both include single sign-on (SSO), domain verification and just-in-time (JIT) provisioning.

JIT provisioning is the automatic part you're asking about: a person's account is created the first time they sign in. For example, a new program coordinator's Claude account would come into existence at their first sign-in. None of these three features is a reason by itself to choose Enterprise over Team, since both plans offer them.